**I've never set `effort` in my life. If I leave it out on Claude Fable 5.2, do I get the same behavior as on Claude Opus 5.5?**

You get one level more. The `effort` parameter controls how deeply the model thinks, and the defaults differ: Claude Opus 5.5 defaults to `medium`, while Claude Fable 5.2 defaults to `high`. A request without `effort` still succeeds on `claude-fable-5-2`, so no error flags the change. It surfaces only as different cost, latency, and results.

Set `effort` explicitly as part of the migration. Then run an effort sweep, comparing the levels on your own evals, to choose the one for Claude Fable 5.2.